`{"type": "auto"}` and `{"type": "none"}` are the only `tool_choice` values that the Claude API supports together with manual extended thinking, the legacy mode set by `thinking: {"type": "enabled"}` and a `budget_tokens` value. `auto` is the default. Forced tool use is therefore unavailable in this mode. The restriction matters most on models whose only thinking mode is manual, such as Claude Haiku 4.5 and Claude Opus 4.5 (deprecated on Anthropic-operated platforms), because they have no adaptive thinking to switch to.